# Timeline of a `release-notes` run

The `release-notes` skill is a sample custom Claude Code skill from the skills reference in the claude-code-setup plugin, published in the anthropics/claude-plugins-official repository. It turns the commits since the last git tag into release notes. Its `SKILL.md`, the file that holds a skill's instructions, reads:

```yaml
---
name: release-notes
description: Generate release notes from commits since last tag
disable-model-invocation: true
---

## Recent Changes
- Commits since last tag: !`git log $(git describe --tags --abbrev=0)..HEAD --oneline`
- Last tag: !`git describe --tags --abbrev=0`

Generate release notes:
1. Group commits by type (feat, fix, docs, etc.)
2. Write user-friendly descriptions
3. Highlight breaking changes
4. Format as markdown
```

**First, the user invokes the skill.** The frontmatter sets `disable-model-invocation: true`, so Claude cannot start the skill itself. The user types `/release-notes`.

**Next, the live data is gathered.** The two lines under "Recent Changes" use dynamic context injection, in which a command in backticks preceded by an exclamation mark acts as a placeholder. The `git log` command supplies the commits from the last tag to `HEAD`, and `git describe --tags --abbrev=0` supplies the tag itself.

**Then the placeholders are replaced.** The output of each command is substituted into the text before Claude sees the skill content. Claude receives the list of commits and the tag name instead of the commands that produced them.

**Last, Claude writes the notes.** The four numbered instructions tell it to sort the commits into groups by type, such as feat, fix and docs, and to describe them in user-friendly terms. Breaking changes are to be highlighted, and the finished notes are to be formatted as markdown.